Ruby developers can give Claude a tool without writing its JSON schema by hand, because the Claude API's Ruby SDK generates that format from a class. The class supplies three things: a description through `doc "..."`, its parameters through `input_schema InputClass`, and its behavior through `def call(input)`. For use with the tool runner (beta), which executes Claude's tool calls, the class inherits from `Anthropic::BaseTool`.

```ruby
class CalculateSumInput < Anthropic::BaseModel
  required :a, Integer, doc: "First number"
  required :b, Integer, doc: "Second number"
end

class CalculateSum < Anthropic::BaseTool
  doc "Add two numbers together"
  input_schema CalculateSumInput

  def call(input)
    (input.a + input.b).to_s
  end
end
```